# Decision guide: which searches the similar marks check runs

In Anthropic's claude-for-legal repository, the ip-legal plugin's `/clearance` skill includes a similar marks check. Its job is to find prior trademarks that are potentially confusingly similar to the proposed one. Whether confusion is actually likely is the attorney's call, and the skill does not make it.

The searches depend on the `## Available integrations` heading in the practice profile, stored at `~/.claude/plugins/config/claude-for-legal/ip-legal/CLAUDE.md`.

**Is a trademark search connector listed?** Solve Intelligence, Descrybe or any MCP exposing TM-registry search qualifies. If so, Claude runs a preliminary search across the relevant classes and jurisdictions and attributes every result to where it came from. It also records the search date and the scope: which registries, which classes, exact-match or fuzzy, and whether designs were searched.

**Is a legal research connector listed?** CourtListener serves here, for case law and TTAB decisions. Claude sweeps for reported disputes that involve the mark or a close variant, under the same attribution rule.

**Is nothing listed?** The output must then say so, in a fixed statement beginning "No database search was run." That statement names what went unsearched: TESS, Solve Intelligence, Descrybe, CourtListener, state registries, Madrid/WIPO, and common law or unregistered-mark sources. It adds that a knockout or full search across those databases is required before any conclusion about availability. Claude may not infer results from model knowledge and present them as search findings. Work continues with the intrinsic-bar analysis and with structured confusion factors, applied only to marks the user identified or that came up in the conversation.